`auto_receptionist_policy` is the resource in the granular OAuth scopes for Zoom Phone auto receptionist policies and their subsettings, as listed in the Zoom plugin for Claude (anthropics/knowledge-work-plugins). Five endpoints use four scopes, each offered with `:admin` (shown) or `:master`:

```
Get an auto receptionist policy      phone:read:auto_receptionist_policy:admin
Add a policy subsetting              phone:write:auto_receptionist_policy:admin
Delete a policy subsetting           phone:delete:auto_receptionist_policy:admin
Update an auto receptionist policy   phone:update:auto_receptionist_policy:admin
Update a policy subsetting           phone:update:auto_receptionist_policy:admin
```